# Reviewer's Briefing: Checking a Remote Node/TypeScript MCP Server

This briefing draws on the Node/TypeScript guide in the mcp-builder skill of Anthropic's anthropics/skills repository, which covers v1 of the MCP TypeScript SDK and applies only to projects already on v1.

**Transport code.** The guide's pattern for Streamable HTTP, the transport it recommends for remote servers, uses an Express app with `express.json()` and imports `StreamableHTTPServerTransport` from `@modelcontextprotocol/sdk/server/streamableHttp.js`. The transport is created inside the `POST /mcp` route, once per request, so the server stays stateless and request IDs do not collide. The handler registers cleanup first, connects second and handles the request last:

```typescript
app.post('/mcp', async (req, res) => {
  const transport = new StreamableHTTPServerTransport({
    sessionIdGenerator: undefined,
    enableJsonResponse: true
  });

  res.on('close', () => transport.close());

  await server.connect(transport);
  await transport.handleRequest(req, res, req.body);
});
```

**Tool registration.** Confirm that the most important and valuable tools are implemented, that each goes through `registerTool` with `title`, `description`, `inputSchema` and `annotations`, and that `readOnlyHint`, `destructiveHint`, `idempotentHint` and `openWorldHint` hold correct values.

**Reuse.** The guide makes composability and code reuse mandatory. Look for shared API clients, reusable helpers for cross-tool operations, error handling in central utilities, composable business-logic functions, and common markdown or JSON field selection and formatting.

**Duplication.** Similar code copy-pasted between tools breaks the guide's rules, and logic written twice belongs in a function. Pagination, filtering, field selection and formatting should be shared, with authentication and authorization logic centralized.

**Build.** Code is built with `npm run build` before `npm start` runs the server, and `npm run dev` gives auto-reload during development. A successful `npm run build` is required before the implementation is considered complete.